Effort, the Claude API setting for tokens spent on a response, showed its effect in the thinking when Anthropic ran an example sweep on Claude Opus 5.5. Thinking ranged from 14–16 tokens at `low` to 2,958–6,427 at `max` over three runs. The visible reply held at about 400–480 tokens across all five levels. Its length came from the prompt, which asked for a recommendation in under 200 words. Counts depend on the prompt and the model.